A second-grade teacher is asked whether she wants complete materials or a short preview. She answers the other questions, writes "45 minutes, and they already know short vowels," and never picks either choice. What will she receive?

Under Anthropic's `k12-lesson-plan-creation` skill, she gets the complete materials. The skill's draft offer gives a choice between the full classroom-ready packet and a quick draft in chat, and it states: "The full packet is the default."

Only two kinds of reply lead to the draft: one that selects the draft option, and one that asks to see the draft. Any other reply, hers included, has Claude run Step 2 (grounding in standards) and Step 3 (building the lesson), then go straight to Step 5, Output, where the documents are made. A teacher who wants the preview needs to choose it or ask for it.